**What name goes on the server certificate for the proxy in a Claude Platform MCP tunnel? I used the machine's internal hostname.**

An internal hostname isn't what gets checked. The certificate's Subject Alternative Name has to match the wildcard `*.<tunnel-domain>`, where `<tunnel-domain>` is the domain assigned to your tunnel. This matters for inner TLS, the TLS connection from Anthropic to your proxy. When Anthropic rejects the certificate at that stage, the proxy logs `tls handshake failed`, and the Subject Alternative Name is one of three things to verify. The other two are that the certificate hasn't expired and that its signing CA is registered with Anthropic for that tunnel. MCP tunnels on Claude Platform are in research preview.